**`default_config` says `auto`, a `configs` entry says `always_ask` for `bash`. Which wins in Claude Managed Agents?**

The `configs` entry wins for the tool it names. `default_config` applies to every tool in the toolset, and each `configs` entry overrides it for one tool:

```json
{
  "type": "agent_toolset_20260401",
  "default_config": { "permission_policy": { "type": "auto" } },
  "configs": [
    { "name": "bash", "permission_policy": { "type": "always_ask" } },
    { "name": "web_fetch", "enabled": false },
    { "name": "web_search", "enabled": false }
  ]
}
```

With this definition, every `bash` call waits for your approval, the two web tools are switched off, and the remaining built-in tools, such as `read` and `edit`, use `auto`, where the server evaluates each call and runs it, denies it or pauses it.